**Design note: admin tokens for people and for pipelines on Claude Platform**

*Context.* Our tooling uses the Admin API for members and roles, invites, workspaces and their members, and API keys. We now also want to manage service accounts, federation issuers, and federation rules. Of the three accepted credentials (Console Admin API key, `org:admin` access token, organization-scoped personal or service account key), only the access token works for these additional resources.

*Pipelines.* CI jobs are non-interactive, so they mint the token with Workload Identity Federation (WIF) and don't run `ant auth login`. Copying a person's exported token into a job is a poor substitute: the value in `ANTHROPIC_AUTH_TOKEN` expires quickly and isn't renewed there.

*People.* Administrators sign in with `ant auth login --profile admin --admin` using the latest `ant` CLI. An organization may reject this with `This organization doesn't allow signing in without an API key`. The fallback swaps `--admin` for `--scope "org:admin"`, giving a token that administers the organization but can't call Claude.

*Expiry.* On a 401, the administrator first reruns the export:

```bash
export ANTHROPIC_AUTH_TOKEN=$(ant auth print-credentials \
  --profile admin --access-token)
```

If that doesn't help, the same login command is repeated, followed by the export.

*Session end.* Administrators return to their previous profile, such as with `ant profile activate default`. That leaves the admin credential stored on disk, so anyone who won't need it for the next session runs `ant auth logout --profile admin` to delete it and revoke its tokens server-side. Someone with no other profile uses `ant auth logout --all`, which revokes tokens and removes all profiles and credentials. Finally, they close the shell, or unset `ANTHROPIC_AUTH_TOKEN` and restore `ANTHROPIC_API_KEY` if they use it.